The advisor tool's `max_tokens` parameter, added to the Claude API on June 2, 2026, put a cap on the advisor model's output for each call. It belongs on the advisor tool definition inside the request's `tools` list:

```
tools[].max_tokens
```

For workloads that had no need of full-length advisor responses, the cap reduced two things: latency and output token cost.